Your job for listing restricted and banned end customers gets a `400` as soon as it adds `enforcement_status[]`, or the Claude API user profiles it retrieves have neither `enforcement_status` nor `enforcement_actions`. In either case, look at the request headers. The fix is to delete one value and keep the remaining betas. The value to delete from `anthropic-beta` is `user-profiles-2026-09-04` or whichever earlier user profiles beta you find there.